**Q: CRED started out with Claude Code from day one, didn't it?**

It did not. According to Anthropic's customer story, CRED, the Indian fintech platform, first saw success with the Claude API, which it used to help automate parts of its design automation suite. After that success, the team went through testing to implement Claude Code, and the story describes the results as powerful. Claude Code is Anthropic's command line tool that enables developers to delegate coding tasks directly from their terminal. The order, then, was the API for design automation first and Claude Code afterward.